A network administrator is setting up routing rules for a login service where each tenant has its own subpath. He needs the list of addresses that Claude.ai will request, and their sequence, so that none is blocked by mistake.

The draft deprecation announcement in the anthropics/claude-ai-mcp repository (effective January 8, 2026) gives the list. When an MCP (Model Context Protocol) server implements Protected Resource Metadata (PRM) and its `authorization_servers` value has a path, such as the example `https://auth.example.com/oauth/tenant42`, Claude.ai's discovery URLs are, in order:

```
1. https://auth.example.com/.well-known/oauth-authorization-server/oauth/tenant42
2. https://auth.example.com/.well-known/openid-configuration/oauth/tenant42
3. https://auth.example.com/oauth/tenant42/.well-known/openid-configuration
```

The first two place the path after the well-known segment, while the third places it before. All three are built from the URL that PRM provided, which is why path-aware discovery still applies here. The draft marks this setup as recommended.